**Q: I'm using the Zoom plugin for Claude. Is there a list somewhere of which Zoom OAuth scope goes with which API?**

Yes. The Zoom plugin, which lives at `partner-built/zoom-plugin` in Anthropic's knowledge-work-plugins repository on GitHub, includes a reference file at `skills/oauth/references/classic-scopes.md`. It lists Zoom's classic OAuth scopes, the named permissions an app requests, grouped by category such as Account, Billing and Calendar. Each entry has the scope name, a short description and the APIs associated with it. For example, `account:read:admin` is described as "View account info" and lists APIs such as "Get account settings". The file credits Zoom's own documentation, https://developers.zoom.us/docs/integrations/oauth-scopes/, as the origin of its contents.